**`overloaded_error` on filtered user profile lists**

`overloaded_error` is the error that the Claude API's `GET /v1/user_profiles` returns in one filtering case. When the request uses `enforcement_status[]`, the query parameter that selects profiles by status (`unrestricted`, `pending`, `restricted` or `banned`), and a profile's enforcement actions cannot be read for the moment, the request fails with this error.